# Design note: Claude Code telemetry and helper scripts after the move to the Enterprise Admin Console

**Context.** Claude Code's OpenTelemetry export and credential helper are currently configured in managed settings on each computer. Both are moving to the Enterprise Admin Console, whose settings apply while a developer is signed in to the organization from Claude Code.

**Order of work.** Settings are entered in the console first. They come off the computers later, after sign-in from Claude Code is on. Because the fields on the **Desktop 3P** pages also apply to Claude Desktop, each value is checked in Claude Desktop too.

**Telemetry.** `CLAUDE_CODE_ENABLE_TELEMETRY` and the `OTEL_` variables are replaced by **OTLP endpoint** and the other OTLP fields on the **Telemetry & updates** page. Two conditions govern removal of the variables:

- If the collector requires a token and some sessions don't use the organization's connection (the provider or gateway on the **Connection** page), an **OTLP headers helper script** is set before the variables are removed.
- If managed settings stay beside the console, the variables remain in them until each computer has Claude Code 2.1.331. A computer that uses `allowedAdminConsoleOrgUUIDs` needs 2.1.336. Earlier versions export only where these variables say.

**Credentials.** `apiKeyHelper` is replaced by a different field, the **Helper script** on the **Connection** page. Its value is the path to a program, so an existing shell command can't be pasted in. Entering the path doesn't put the program on any computer, and installing it on each one remains a deployment task.